**"The permission request could not be delivered to the team lead (mailbox write failed)". Did the lead deny the tool call?**

No decision was made, because the lead never saw the request. In a Claude Code agent team, a teammate's permission request reaches the lead through a mailbox file under `~/.claude/teams/{team-name}/inboxes/`. The error `The permission request could not be delivered to the team lead (mailbox write failed)` means Claude Code couldn't write that message, so nobody approved the tool call. Mailbox writes fail when the file can't be created or updated, for example on a full disk, in an unwritable directory, or while another agent holds the inbox lock too long. Have the teammate try again, then check disk space and write access to `~/.claude/teams`.